Once the `diagnostics` subagent became the tool `diagnose_device` in the v1 variant of the anthropics/single-agent-loop-kit support-desk example, the router's instructions changed to match. A single new paragraph covers two things: calling that tool, and asking for a missing serial number. Diagnostics also no longer appears among the specialists the router is told about. These edits were made in the router prompt file, `app/prompts/router.md`.